A market research firm builds every Claude API request with one shared function, whether the request serves a live analyst or a weekly bulk run over survey answers. After someone taught that function to name backup models, the weekly batch began failing with a 400 `invalid_request_error` that ends like this:

```text
The `fallbacks` parameter is not supported for batch requests.
```

The function now adds `fallbacks`, the field for server-side fallback. This beta feature (`server-side-fallback-2026-07-01`) has the API retry a refused request on another model, but it doesn't apply to batches.

The repair has two parts. First, leave `fallbacks` out of every request that goes into a batch, because a single one gets the entire batch rejected. Second, retry refused batch requests in the firm's own code. The live, non-batch requests on the Claude API can keep the field.